Credit notes and adjustments in Sequence can be checked by Claude alongside the invoices they relate to. Two tools deal with credit notes: `listCreditNotes` and `getCreditNote`. Both are supplied by the Sequence connector for Claude, which the Claude marketplace lists for billing, invoicing and revenue data and which counts credit note review among its key features.